**Switching models by command, model ID or selector**

Switching to Anthropic's Fable model from within Claude Code takes one command, provided the Claude Code version is 2.1.321 or later:

```
/model fable
```

From code, such as a Messages API call written in Python, the identifier to set as the model is:

```
claude-fable-5-2
```

Both routes lead to Claude Fable 5.2, which can also be chosen from the model selector.